Time to first token (TTFT) measures how long a model takes to generate the first token of a response. It is one component of the model's overall latency, and it matters when evaluating the performance of a model such as Claude. This definition follows a reference answer in the Claude Cookbook's retrieval augmented generation (RAG) guide, published July 2, 2024.